An application that needs precise, contextual answers from Claude across a large collection of documents is a strong candidate for retrieving only relevant sections instead of sending whole documents. That route demands more engineering at the start than putting full documents into prompts, so the gain has to be weighed against the added complexity case by case. The technique being weighed is Retrieval Augmented Generation (RAG).